Hoping to get the "experimental" label off a status page, the developer of a subtitle-timing tool considers switching models. His agent runs shell commands in a hosted container, and he reasons that pairing it with a different model, say `claude-sonnet-4-6` in place of `claude-opus-5-5`, might make the container generally available.

The hosted container is a cloud sandbox in Claude Managed Agents, and the model has no bearing on its status. Cloud sandboxes are in beta on every model. Both `claude-sonnet-4-6` and `claude-opus-5-5` are supported, as is `claude-haiku-4-5-20251001`, and with each of them the sandbox is a beta feature that requires the beta header `managed-agents-2026-04-01`. He can pick the model on other grounds, and the status page should say beta whichever one he picks.